**`--forward-subagent-text` in Claude Code**

The `--forward-subagent-text` flag arrived in Claude Code 2.1.211, released July 15, 2026. It made Claude Code include the text and the thinking of subagents in stream-json output. A subagent is an agent to which the main session delegates work. The same release added an environment variable with the same effect, `CLAUDE_CODE_FORWARD_SUBAGENT_TEXT`, so the behavior could be requested either on the command line or through the environment.